A chess coaching app has a "think harder" toggle, and players flip it whenever they like, sometimes before typing anything. The developer has written a queue that delays the change until the next player message, because system messages with content can't come first or follow a plain text reply.

In the Claude Messages API, a mid-conversation system message (`role: "system"` inside `messages`) that has empty content and only sets the effort level gets looser treatment. This effort-only message renders nothing at its position. It may be the first entry in `messages`, and it may follow any turn, so the queue is unnecessary for the toggle.

One constraint remains: the message goes after everything already sent. The app appends it to the existing history and does not slip it in among earlier turns. Adding text such as "explain each move" would bring the stricter placement rules back.